With one afternoon to move a running club's race-results helper from Claude Opus 4.1 to Claude Opus 5.6, a volunteer developer has to decide what comes first. The helper has Claude calculate age-group standings by running code, then edit the results file.

Two tools are involved, and their updates carry different weight. The text editor tool is a hard requirement: `text_editor_20250728` is the only version that Claude Opus 5.6 accepts. It is declared with the name `str_replace_based_edit_tool`, and code using the `undo_edit` command should be removed.

The code execution tool, which does the calculations, comes with a softer recommendation. For an app that uses `code_execution_20250522`, upgrading to `code_execution_20260521` is worth considering during the move from Claude Opus 4.1. The volunteer fixes the text editor declaration first and then weighs the code execution upgrade with whatever time remains.